**How do I find out which Claude model to switch to when mine gets retired?**

*First time maintaining a production integration. A colleague mentioned that old models go away, and I have no idea where that's announced or how I'd pick a successor.*

Your colleague is right. Anthropic retires older Claude models on a regular basis as safer and more capable ones launch. It publishes every API deprecation on the Model deprecations page, https://platform.claude.com/docs/en/about-claude/model-deprecations, along with recommended replacements. Look up the model ID that your code sends, and if it appears among the deprecations, start from the replacement that Anthropic recommends. Since retirements recur, it makes sense to check that page periodically as part of maintaining the integration.